# Side by side: clean Claude Code sessions in PowerShell and in Bash or Zsh

A clean session runs Claude Code from an empty directory, with `CLAUDE_CONFIG_DIR` pointing to a fresh replacement for `~/.claude` and `--setting-sources user` turning off project configuration. The shells differ in how long the variable lasts. In both, start with no Claude Code session running.

## Bash or Zsh

```bash
mkdir -p ~/claude-clean/empty && cd ~/claude-clean/empty
CLAUDE_CONFIG_DIR=~/claude-clean/config claude --setting-sources user
```

The variable covers that one launch only.

## PowerShell

```powershell
New-Item -ItemType Directory -Force "$HOME/claude-clean/empty" | Out-Null
Set-Location "$HOME/claude-clean/empty"
$env:CLAUDE_CONFIG_DIR = "$HOME/claude-clean/config"
claude --setting-sources user
```

Here the variable remains set for the rest of the PowerShell session, and each later `claude` launch in that window uses the clean directory too. To go back to your usual directory, run this before the next launch:

```powershell
Remove-Item Env:CLAUDE_CONFIG_DIR
```

## What is the same

Seeing the first-run setup screens again on the first launch tells you, in either shell, that the clean directory has taken effect.

## Where the difference matters

Suppose the problem disappears in the clean session, which places the cause in your user or project configuration. You copy `~/.claude.json` and the files in `~/.claude` into `~/claude-clean/config` one by one, and none of them restores it. The next test runs from your project directory, in the same shell, without `--setting-sources user`. Bash and Zsh need the variable repeated, as `CLAUDE_CONFIG_DIR=~/claude-clean/config claude`. PowerShell still holds it, so `claude` alone is enough.